**Q: I'm new to this plugin. I assume I have to give `/analyze-swap-curve` a currency, a reference index and a date every time I run it. Is that right?**

No, only the currency is required. In the LSEG Financial Analytics Plugin, `/analyze-swap-curve` asks for a currency such as EUR, USD, GBP, CHF or JPY. The reference rate index, for example ESTR, SOFR, SONIA or TONA, is optional. The valuation date is optional as well and defaults to today. The command's argument hint marks the currency with angle brackets and the index with square brackets:

```
argument-hint: "<currency e.g. EUR> [index e.g. ESTR]"
```

Following that hint, a run for euro swaps on ESTR looks like this:

```
/analyze-swap-curve EUR ESTR
```